**Order of operations in the quiet-agent reminder loop**

The quiet-agent reminder loop, in Anthropic's beta Python example for the Claude API, first appends the assistant response and exits if `stop_reason` is not `"tool_use"`. It then appends the `tool_result` blocks as a user message. After updating its count of silent steps, it may add a turn-scoped system reminder, an instruction lasting until the next user message.

```python
messages.append({"role": "assistant", "content": response.content})
# ... build results from the tool_use blocks
if response.stop_reason != "tool_use":
    break
messages.append({"role": "user", "content": results})
# ... update quiet_steps
if quiet_steps >= QUIET_LIMIT and reminders < MAX_REMINDERS:
    messages.append(
        {"role": "system", "content": REMINDER, "clear_at": "next_user_message"}
    )
    quiet_steps = 0
    reminders += 1
```